**The data I need lives in a vendor portal that requires my login. Can Claude get in there for me?**

Claude Cowork can, provided that Claude in Chrome is connected. With that connection in place, Cowork navigates your logged-in browser and opens pages as you. This covers vendor portals like yours, as well as internal dashboards and forms behind a login. Navigating your logged-in browser is one of the things that only Cowork can do, so Claude Chat is the wrong mode for this job. Connect Claude in Chrome, then describe the task to Cowork, for example which portal to open and what to pull from it.